Someone who wants to search European procurement data, or to manage a pipeline of tenders, can find a plugin for both tasks in the Claude marketplace on claude.com. That plugin is called Cobrief. Its marketplace page, at claude.com/marketplace/plugins/cobrief, names those two uses and carries an "Add to Claude" link.